**Telling the MCP Registry where an npm-packaged server lives**

Because the MCP Registry (currently in preview) hosts metadata and no artifacts, a Model Context Protocol (MCP) server published on npm needs a record pointing to its package. That record is an entry like this one:

```json
{
  "registryType": "npm",
  "identifier": "@my-username/mcp-weather-server",
  "version": "1.0.1",
  "transport": {
    "type": "stdio"
  }
}
```

It sits in the `packages` array of `server.json`. The same file also carries `name`, `description`, `version`, a `repository` object with `url` and `"source": "github"`, and `$schema` set to `https://static.modelcontextprotocol.io/schemas/2025-12-11/server.schema.json`.